Daniel, a freelance DevOps consultant, is defining an access group in Terraform for a client's design studio and wants to add a person to it without copying the group's identifier by hand.

The documented example for `anthropic_rbac_group_member`, a resource of the public-beta Anthropic Terraform provider that puts a User in an RBAC Group, shows the pattern:

```terraform
resource "anthropic_rbac_group_member" "example_rbac_group_member" {
  rbac_group_id = anthropic_rbac_group.example_rbac_group.id
  user_id       = "user_01WxYzAbCdEfGhJkMnPqRsTu"
}
```

The two arguments are filled in different ways. `rbac_group_id` references the `id` of an `anthropic_rbac_group` resource named `example_rbac_group`, so the value comes from the group defined in Terraform. `user_id` is a literal string, here a sample ID that begins with `user_`. Daniel points the reference at his own group resource and replaces the sample with the real User's ID.